`anthropic-org-<ORGANIZATION_UUID>=true` is the label that a Google Cloud KMS key needs before it can serve as a customer-managed encryption key (CMEK) for Claude. The label's key is `anthropic-org-` followed by your Anthropic organization ID, and its value is `true`. The organization ID is the UUID without the `org_` prefix, and it has to be written in lowercase. A key that lacks this organization label fails verification.